`[{"type": "redacted"}]` is the message content that a client of Claude Managed Agents (beta) receives in place of advice when the advisor, a model that the session's primary thread consults mid-turn, has a redacted policy. The placeholder appears on every client surface, while the agent reads the full advice server-side. The policy belongs to the advisor model and mirrors the result variants of the advisor tool on the Messages API: a model that returns plaintext there delivers readable text content in Managed Agents too. Claude Opus 5.6, the default advisor choice, is a redacted advisor.